Ingrid, an analyst at an energy company, wrote a parser that reads the same counter name from every product block in a connector usage row. It works for Claude Code and Cowork but finds nothing for chat.

The beta Get Connector Usage response (`GET /v1/organizations/analytics/connectors`) uses two field names:

- `distinct_conversation_connector_used_count` appears in `chat_metrics` and `chat_cowork_unified_metrics.chat`.
- `distinct_session_connector_used_count` appears in `claude_code_metrics`, `cowork_metrics`, each Office product in `office_metrics` (`excel`, `outlook`, `powerpoint`, `word`), and `chat_cowork_unified_metrics.sessions`.

Her parser should pick the name by block. It also has to allow for gaps: `chat_cowork_unified_metrics`, which covers Chat and Cowork unified, is omitted where that feature is not available, and its counts are null in date-range mode where they cannot be computed. Calling the endpoint takes a Claude Enterprise plan and an API key with the `read:analytics` scope.